**Q: Writing unit tests around a Python callback handler for Claude Linked billing. Which exceptions should each failure raise?**

Anthropic's Python sample handler for Linked billing (beta) uses three exception types. It opens with these checks, where `params` holds the callback's parameters and `state` is the value you stored:

```python
if not secrets.compare_digest(params.get("state", "").encode(), state.encode()):
    raise ValueError("state does not match")
if params.get("iss") != "https://identity.anthropic.com/users":
    raise ValueError("iss does not match")
if "error" in params:
    raise PermissionError(params["error"])
```

It then posts the code exchange to `auth.claude.com` and finishes like this:

```python
if not response.is_success:
    raise RuntimeError(f"Exchange failed: {response.status_code} {response.text}")
return response.json()
```

So test for `ValueError` on a bad or missing `state` or `iss`, `PermissionError` on an `error` parameter, and `RuntimeError` on an unsuccessful exchange. The success case returns the parsed JSON, which holds `connection_id` and the tokens.